**How an MCP client hears about list changes and resource updates**

To learn when a list changes or a resource is updated, a Model Context Protocol (MCP) client following the 2026-07-28 specification asks the server for a long-lived stream. That stream delivers the notification types the client requested. The pattern is named Subscribe and Notify, and the client opens the stream by sending a `subscriptions/listen` request.